Outputs that agents produced through the Files API on self-hosted Claude Managed Agents 0.20.0 can't be served by an older release after a redeploy. To keep them, halt new work for agents, wait for sessions to finish, and download what matters before 0.20.0 goes down. Clients then need one change, as the older server can refuse a beta they may be sending: drop `self-hosted-files-2026-12-09`.